# Decision guide: special cases when submitting a StockPilot solution

The submit-solution skill, stored at `agent-decomposition/.claude/skills/submit-solution/SKILL.md` in the GitHub repository anthropics/cwc-workshops, walks a StockPilot workshop attendee through committing their `agents/starter/agent.py` decomposition and opening a pull request (PR) with the solution and workshop feedback. It tells Claude how to handle several situations.

**The diff shows nothing.** Claude reviews the work with `git diff main -- agent-decomposition/agents/starter/agent.py`. Empty output means the attendee has not edited the starter agent, and Claude should ask if they worked in another file. When there are changes, Claude briefly walks through which tools were dropped, which skills were enabled and which subagent approach was wired.

**The attendee's name is unknown.** Claude asks for a name or handle, which the branch `solution/<their-name-or-handle>` needs.

**The attendee cannot push to anthropics/cwc-workshops.** They fork first with `gh repo fork --clone=false` and push to the fork. Otherwise the branch goes up with `git push -u origin solution/<their-name-or-handle>`.

**It is unclear what belongs in the commit.** Claude adds `agent-decomposition/agents/starter/agent.py` and commits with the message "Workshop solution: <subagent approach>, <score>%". Both `evals/reports/` and `.stockpilot_ids.json` stay out.

**Time is short.** The feedback questions are still asked. The skill says not to skip them to "save time", because the feedback is the point.

**The attendee has not yet seen the diff or the PR body.** Claude waits, since the PR is opened only after the attendee has seen both.